**Q: Isn't SuperNinja a documentation tool like Mintlify? I saw both under Business intelligence.**

They share that category in Anthropic's "Powered by Claude" directory, a curated list of businesses that use Claude, but they do different work. SuperNinja, from NinjaTech AI, is listed as an AI agent for work. It has its own virtual computer and completes workflows ranging from deep research to coding. Mintlify is the documentation product: an AI-native platform that helps teams create, maintain and scale documentation sites built for both people and LLMs (large language models). Mintlify appears under Creative content as well as Business intelligence, while SuperNinja appears under Business intelligence.